**Q: I run several Claude Code sessions that message each other. I gather that one session can't get another to treat a relayed message as if I had said it. True?**

True, since Claude Code 2.1.166, which hardened cross-session messaging. Messages relayed through `SendMessage` from other Claude sessions no longer carry user authority. That has two consequences. A receiving session refuses permission requests that were relayed to it, and auto mode blocks them. So if session A uses `SendMessage` to pass a permission request to session B, session B does not treat the request as coming from you, and it refuses it.